**`New`, `Get`, `Update` and `List` on `client.Beta.Agents`**

`client.Beta.Agents` is the beta agents service in Anthropic's Go SDK. `New` sends POST /v1/agents, `Get` sends GET /v1/agents/{agent_id}, and `Update` sends POST /v1/agents/{agent_id}; all three return `*anthropic.BetaManagedAgentsAgent`. `List` sends GET /v1/agents and returns `*pagination.PageCursor[anthropic.BetaManagedAgentsAgent]`. `Get` and `Update` take the agent ID before their params struct.

```go
// anthropic.BetaAgentNewParams, anthropic.BetaAgentGetParams,
// anthropic.BetaAgentUpdateParams, anthropic.BetaAgentListParams
agent, err := client.Beta.Agents.New(ctx, newParams)
agent, err = client.Beta.Agents.Get(ctx, agentID, getParams)
agent, err = client.Beta.Agents.Update(ctx, agentID, updateParams)
page, err := client.Beta.Agents.List(ctx, listParams)
```